Displaying all of a shared screen's content, with letterboxing where necessary, depends on the aspect argument given when subscribing in the Zoom Video SDK for Windows. The share canvas's `subscribeWithView` method takes the window handle first and the aspect second, as in this call from the Canvas API approach:

```cpp
shareCanvas->subscribeWithView(shareWindow_, ZoomVideoSDKVideoAspect_Original);
```

The constant that produces this full-content display is `ZoomVideoSDKVideoAspect_Original`.